**I haven't built a spreadsheet of funders yet. Does that mean Claude can't chart my grant options?**

It can. Claude needs no particular context to build a grant options chart in Claude.ai chat. Describe the funding landscape you're looking at, and Claude can fill the chart from what it knows about the major programs. In that case, expect the success rates to be roughly right for major federal mechanisms and less certain for foundations that don't publish theirs, and check the program's page before writing an application.

A spreadsheet does improve the result. If you have one with award amounts, rough success rates and deadlines, attach it, and the chart will be grounded in your actual pipeline.